# Troubleshooting Managed Agents session events on Amazon Bedrock

These entries cover the beta Claude API's Managed Agents sessions on Amazon Bedrock.

**A streamed preview starts, but the final message never comes.**
Previews (`event_start`, `event_delta`) are what the `event_deltas[]` query parameter adds to the event stream. A model request that ends early through an error or interrupt produces no final event. Look for the terminal `span.model_request_end`, which closes the preview in that situation.

**The text assembled from deltas differs from the finished message.**
Deltas are best-effort. Use the final event, which carries the complete content when it is produced.

**`agent.thinking` events contain no reasoning text.**
This is expected. The event indicates that the agent is making forward progress through extended thinking. It is a progress signal with three fields, `type`, `id` and the `processed_at` timestamp, and it carries no thinking content.

**Some built-in tool calls appear to have no result.**
Check whether the client listens for only one event type. A built-in tool call's result can be either a `user.tool_result` event or an `agent.tool_result` event, so handle both.

**Sending `user.define_outcome` returns a 400 error.**
Outcomes are not supported on Amazon Bedrock, and a request that sends this event fails. When the error includes details, `error.details.error_code` reads `feature_unsupported_on_platform`. Details are not guaranteed, so do not depend on that field being there. Remove the event from requests that target Amazon Bedrock.